**Q: I assumed the handoff memos in Anthropic's legal-clinic plugin were named after the student who's leaving. Is that how the files work?**

They are named after the case, not the student. In the legal-clinic plugin (Claude for Law School Clinics, part of the claude-for-legal repository), each end-of-semester handoff memo uses the case's case_id as its filename, in the form `[case-id].md`. The case_id is the identifier for the case, and it comes from `deadlines.yaml` or from the intake record. Using it keeps the memo's name consistent with the other files kept for that case. The outgoing student's name appears inside the memo as part of its contents.